**Doesn't the SDK handle the beta flag when I attach storage to a workspace?**

*Registering my bucket for Enterprise Frontier Safeguards worked from Java with no beta value, so I figured attaching it to a workspace would be the same. Is it?*

It isn't. The Anthropic SDKs, Java included, send `anthropic-beta: efs-2026-10-01` automatically on External Storage requests, the ones that deal with Anthropic's record of your bucket. Attaching or detaching customer-owned storage is a workspace request that sets `inference_data_privacy`, and the SDK leaves the beta header off those. Pass `efs-2026-10-01` to the SDK explicitly on each such call. Your credential and the `anthropic-version` header are still sent for you. Enterprise Frontier Safeguards itself is a beta feature.